**Queueing context, then exporting the transcript**

A tutoring app adds a student's notes to the conversation before asking Claude anything, and exports the whole session at the end. On message threads (beta header `message-threads-2026-08-12`), the SDK helper covers both needs. Adding messages with no request is the job of `thread.append(...)`, written `thread.Append(...)` in C# and Go and `$thread->append(...)` in PHP. The complete conversation is available from `thread.messages`, which is `thread.Messages` in C#, `thread.Messages()` in Go, `thread.messages()` in Java and `$thread->messages()` in PHP.